Three to six weeks is the turnaround for an initiation report, an equity research document that takes in the complete company and focuses on everything. An earnings update is due in 1-2 days, deals with quarterly results, and concentrates on what is new. The contrast is drawn by the earnings-analysis skill, which the earnings-reviewer agent plugin in anthropics/financial-services uses for the faster format.